A release engineer at a manufacturer works with code on both github.com and self-hosted GitHub servers. Her report on approval rule changes lists numeric GitHub IDs, and she cannot tell which host each number belongs to.

Two fields in the Claude Compliance API activity feed (GET `/v1/compliance/activities`) settle it. They appear on the `claude_code_approvals_org_policy_updated` activity, which records an admin's change to the Claude Approvals policy setting for one GitHub organization.

`ghe_configuration_id` is the ID of the GitHub Enterprise Server configuration that the GitHub organization is on, and it is null for github.com. `repository_ghe_configuration_id` is the ID of the GitHub Enterprise Server configuration that the policy repository is on. It is null in two cases: for github.com, and where `github_repository_id`, the ID of the repository holding the policy, is itself null. She should check `github_repository_id` before labelling a null repository host as github.com.